**Pull request reviews from Claude without hosting anything**

Organizations on a Team or Enterprise plan can have Claude review their GitHub pull requests without writing a workflow or running any infrastructure of their own. Anthropic hosts the service and does the review work on its own systems, reaching the repositories by way of the Claude GitHub app. This managed option is named Code Review, and it is switched on rather than built.